**Seeing when a deployed agent last ran and runs next**

An agent that runs at 9:00 every weekday in Los Angeles time is expressed, in the Claude Managed Agents beta, with `"type": "cron"`, `"expression": "0 9 * * 1-5"` and `"timezone": "America/Los_Angeles"`. The example response for `GET /v1/deployments/{deployment_id}` puts the latest run in `last_run_at` (`"2026-03-16T16:00:09Z"`) and future runs in the array `upcoming_runs_at` (`"2026-03-17T16:00:00Z"`, `"2026-03-18T16:00:00Z"`). These five fields together form the deployment's `schedule` object, an optional part of a deployment.